After a reorganization at a game studio, the "Prototype" team became "Live Ops", and its administrator, Mei, keeps confusing that team's Workspace with another one in the Anthropic Console. She wants a new label and a distinct color. Her design file lists the color as `orange`, with the shorthand `#F80` beside it.

Update Workspace, in the Claude API's beta organization API, covers both changes. The `name` field takes the Workspace's name, from 1 to 255 characters. The `display_color` field is the hex color code that represents the Workspace in the Console. It must match `^#[0-9A-Fa-f]{6}$`: a `#` followed by exactly six hex digits, at most 7 characters. Neither `orange` nor `#F80` fits that pattern, so Mei sends the full form to `POST /v1/organizations/workspaces/{workspace_id}`:

```json
{
  "name": "Live Ops",
  "display_color": "#FF8800"
}
```